**Workloads that gain little from scripting tool calls**

If Claude has to think about one result before choosing the next call, a trip back through the model is unavoidable and a script cannot remove it. The same low payoff applies when a user must respond right away between calls. A few calls returning short responses may even cost more, because running a container and writing a script can outweigh what is saved, most of all on a conversation's opening turn. These are the weak-fit cases for programmatic tool calling, the Claude API feature that calls tools from code via `code_execution_20260120` or later.